A café manager exports the time-clock records for the period and finds a mess: one barista has a start with no end, another has two entries covering the same afternoon, and a third shows a shift lasting two minutes.

The payroll-prep skill in Anthropic's Small Business plugin checks four kinds of missing or broken punches (clock-in and clock-out records):

- A clock-in with no clock-out leaves the shift's hours unknown, and this check always fires.
- A clock-out with no clock-in gets the same treatment.
- A zero-length shift, in and out within a few minutes, is usually a double-tap but is still asked about.
- Overlapping shifts for one person are flagged and never merged.

The skill's sample wording reads: "Marcus, Thursday 3/12: clocked in 6:40 AM, never clocked out. Hours unknown. What did he work?"